To collect every item from a cursor-paged Claude API list by hand, work in a loop. Make the list request and take the items out of the response's `data` array. If the response's next-page cursor is `null`, stop. Otherwise, repeat the request with that cursor in the `page` query parameter. The maximum number of items returned each time is set by the `limit` query parameter. The cursor in this loop is the `next_page` field, used by many, though not all, Claude API list endpoints.